Before an engineering office in Turin adds anything to Claude, its IT coordinator, Davide, writes down what the package contains and which outside service it talks to. The engineers have asked for Plintify, a Claude plugin for Italian construction documentation.

Its marketplace page answers under "What's included". There is a connector, also named Plintify, which connects to app.plintify.com. Alongside it come skills, each devoted to a part of the work. They include `capitolato` for the special tender specifications, `chiusura-cantiere` for the site closure checklist, `computo` for the bill of quantities, and `cronoprogramma` for the works schedule. Two more are `dati-dello-studio`, on reading the firm's data when Plintify is connected to Claude, and `nuovi-prezzi`, on new prices set while works are in progress. Davide notes app.plintify.com as the address involved.